**`Monitor` allow rules under Claude Code auto mode**

`Monitor` allow rules are permission rules that allow Monitor commands in Claude Code. Version 2.1.236, released on August 19, 2026, improved auto mode so that these rules are set aside for as long as auto mode is active. As a result, Monitor commands began to be reviewed the same way that Bash commands are reviewed.